**Browser state report: who validates the tabs**

The state report, which your code supplies to the beta browser toolset through `_browser_state` (Python SDK) or `browserState` (TypeScript SDK), is subject to tab rules enforced by the Claude API. A report that violates them is rejected. The SDK offers partial protection at best: uniqueness of tab IDs goes unchecked, the number of tabs goes unchecked, and whether one tab is active is checked only some of the time. A driver has to get these three points right by itself.